**Q: Weird one: my coworker and I both have custom roles in the same Claude Enterprise org, but her organization settings menu is way longer than mine. Is my account broken?**

Your account is most likely fine. On Claude Enterprise plans, organization settings shows only the sections that a member's permissions cover. If your custom roles don't give you a particular admin permission, such as Billing or Privacy, that section doesn't appear for you.

Your coworker's roles probably grant more admin areas than yours do. Each area is set to "No access," "Can view," or "Can manage" on the Permissions tab of the role editor, and "No access" is the level that leaves it out. If you need a missing section, ask whoever manages roles to grant it.